**Reporting on selected child organizations**

A parent organization can view token usage for only some of its child organizations through the Claude API's beta Get Token Usage By Dimension endpoint (`GET /v1/organizations/analytics/usage`), provided the API key was created at the parent organization level. The children, up to 100, are listed by `org_` ID or organization UUID in `organization_ids[]`, and `group_by[]=organization_id` separates their values. Listing an organization that is not a child of the parent matches no usage. A child with HIPAA readiness enabled never appears in the report, and a request that names it gets a 400 error.

```
GET /v1/organizations/analytics/usage?starting_at=2026-04-01T00:00:00Z&organization_ids[]=org_...&organization_ids[]=<organization UUID>&group_by[]=organization_id
```